On the Claude API, a Developer API key's type and scope decide which workspace a request runs in. Two cloud offerings drop that model and have each request state its workspace, one in the `anthropic-workspace-id` header and the other in the base URL. They also expect Admin API workspace calls to use the platform's base URL and credentials. The header approach belongs to Claude Platform on AWS, and the base URL approach belongs to Claude Models on Google Cloud (Anthropic managed).